A site reliability engineer at a newspaper plans to alert the team whenever someone changes Claude's settings in the newsroom Slack workspace, using a timestamp as the trigger. The timestamp is `updated_at` on the Anthropic Terraform provider's `anthropic_beta_claude_tag_slack_workspace` data source, and it needs careful reading.

`updated_at` is the time Claude Tag's record of the workspace last changed. It moves on every change to a setting, but it can also move when something that no response holds changes. A later value says to read the workspace again; it does not say that a setting changed. The engineer should treat a newer `updated_at` as a cue to reread the workspace and compare `settings` before alerting. One more limit matters: attaching or detaching a Bundle does not by itself move `updated_at`.